Setting up storage for a hotel chain that uses its guest-messaging product, a developer sees a parameter asking for 20 hex characters and considers generating a random string.

A random value won't work. In the Enterprise Frontier Safeguards (EFS) CloudFormation template, `RoleDigest` makes the stack's IAM role names unique, and with a wrong value Anthropic cannot find the roles. It is 20 characters from 0–9 and a–f, and belongs to one organization ID, user profile ID and bucket name. This bash or zsh command computes it:

```bash
printf %s 'anthropic-efs:<OrganizationId>:<UserProfileId>/<BucketName>' |
  sha256sum | cut -c1-20
```

Because the hotel's bucket has a `UserProfileId`, the command is required. A bucket without one drops `<UserProfileId>` and the colon in front of it, or takes the value from the Claude Console. On a Mac lacking `sha256sum`, substitute `shasum -a 256`.